A game studio gives its designers a way to ask Claude about build status. The engineer who set it up took a shortcut: the MCP server that answers those questions is attached to the same Docker network as the tunnel's own containers. Now he would like to change a setting without interrupting anyone.

For a Claude Enterprise MCP tunnel on a single Docker Compose host, the no-gap method starts a second Compose project before stopping the first. It isn't available in this setup. The new project gets its own Docker network, so the method requires that the MCP servers don't use the first project's network.

He therefore uses the standard deploy from the install's deployment directory and accepts the gap:

```bash
docker compose stop tunnel-client &&
  docker compose up -d --force-recreate mcp-proxy tunnel-client &&
  sleep 5 && docker compose logs mcp-proxy
```